Adaptive thinking, in which Claude determines whether and how long to reason, carries nothing over from the previous request's decision: it begins again each time. That makes it a fit for agents on Claude Platform whose steps differ in difficulty. In a tool loop, where Claude calls tools and receives their results, thinking can appear ahead of the first call, following any result, or nowhere. Client code therefore has to handle responses that contain thinking blocks and responses that don't.